**Free, instant or identical results in a Claude eval**

An eval row showing `$0.00` under `cost_usd` or `0.0` under `latency_s` almost never means that the Claude application ran for free or instantly. The same suspicion applies when `usage` comes back empty or when one metric holds the same value on every case. Three causes are worth checking in the script that runs the eval: a mismatched field name, a lookup that failed silently, and a default value that hid an exception. Such a value should be handled as a runner bug; reporting it as a result is the failure mode called trusting a zero.